**Resending with `"error"` to get an explanation**

`"error"` is a value of `thinking.block_binding.prefix_mismatch_behavior` in the Claude API, sent with the beta header `thinking-binding-controls-2026-08-01`. It turns a thinking block that fails the prefix check (its earlier content changed) into a 400 error. If you have a `prefix_binding_mismatch` entry but no request logs, send the request again with this value:

```json
{
  "thinking": {
    "type": "adaptive",
    "block_binding": {
      "prefix_mismatch_behavior": "error"
    }
  }
}
```

The message may contain a sentence that says what differs. That sentence isn't always present.